**Q: MCP Python SDK: different decorators for static and parameterized resources?**

One decorator handles both. In the Model Context Protocol (MCP) Python SDK, `@mcp.resource()` creates direct resources (static URIs) and templated resources (URIs with parameters). You give it the resource URI and a `mime_type`, which hints to the client what kind of data is returned. The URI is what distinguishes the two types:

```python
@mcp.resource("docs://documents", mime_type="application/json")
def list_docs() -> list[str]:
    return list(docs.keys())

@mcp.resource("docs://documents/{doc_id}", mime_type="text/plain")
def fetch_doc(doc_id: str) -> str:
    if doc_id not in docs:
        raise ValueError(f"Doc with id {doc_id} not found")
    return docs[doc_id]
```

With `docs` as a mapping of IDs to contents, `list_docs` is direct and `fetch_doc` is templated.